**Refusing quietly so a manager can explain in person**

Priya leads a design team and wants to tell a colleague face to face why his request for a bigger spending allowance was declined. She asks the administrator to make sure that no automatic message reaches him first.

By default, Anthropic sends the requester an email when a spend limit increase request is denied through the Claude API's beta organization API. The Deny Spend Limit Increase Request endpoint accepts one body parameter, the optional boolean `suppress_notification`, and setting it stops that email:

```bash
curl https://api.anthropic.com/v1/organizations/spend_limit_increase_requests/$SPEND_LIMIT_INCREASE_REQUEST_ID/deny \
    -H 'Content-Type: application/json' \
    -H 'anthropic-version: 2026-10-21' \
    -H "Authorization: Bearer $ANTHROPIC_API_KEY" \
    -d '{"suppress_notification": true}'
```

If the administrator sends an empty body, `{}`, the colleague gets the email.